Custom roles on Claude Enterprise plans are organization roles that can carry admin permissions, meaning access to particular administrative areas. Billing and privacy are two such areas. A member who holds a custom role with one of these permissions can reach that area while remaining outside the Owner role, so an organization on an Enterprise plan can grant a specific piece of admin access without promoting the person to Owner.